**Example: looking up a prospective EFS customer**

Say Example Co asks a platform that serves Claude through Amazon Bedrock for Enterprise Frontier Safeguards (EFS). The platform does the lookup itself: it downloads Anthropic's eligibility list to its own systems and searches the list for Example Co. Finding the company there confirms eligibility. If the search comes up empty, the next move is to ask a person, and the same people can supply a script for the lookup. In both cases that is the platform's Anthropic account team.